**What the assistant turn needs in a Skills follow-up**

When a user asks a new question after a Claude Messages API response that used Agent Skills, the previous assistant turn can be reduced to its text blocks. In the Anthropic Python SDK, join them from the prior response, called `response1` here:

```python
assistant_turn = {
    "role": "assistant",
    "content": "\n".join(
        block.text for block in response1.content if block.type == "text"
    ),
}
```

Text alone is enough because the state of code execution travels separately. The follow-up request preserves it by passing the container ID, `response1.container.id`, as `id` in the `container` parameter next to the Skills list.